`stop_reason: "max_tokens"` means a Messages API response ended at its token limit. On Claude Haiku 5.5 it can appear before any text has been written, because thinking counts toward `max_tokens` and a small limit can be used up first. There are two remedies. One is raising `max_tokens` so that thinking has room. The other is choosing a lower effort level through `output_config.effort`, the setting that governs how much the model thinks.